One computer in the back office of a cabinetmaking workshop hosts the agent that turns customers' sketches into cut lists. The owner has no cloud storage account and wants uploaded sketches kept on that machine's disk.

Self-hosted Claude Managed Agents supports this through the Files API's `directory` backend. Two settings in the server's YAML settings file are needed:

- `files.store.backend`, set to `directory`. Without a backend, the Files API is off.
- `files.store.directory.path` (`CMA_FILES__STORE__DIRECTORY__PATH`), set to a path such as `/srv/sketches`. It has no default and applies only to this backend.

The path must be that of an existing directory, so create it before restarting the server. Unlike `azure`, `gcs`, and `s3`, this backend doesn't require `store.backend: postgres`. It is for servers on one host, which suits the workshop now but wouldn't suit a second server on another machine.